A role on Claude Platform on AWS may be unable to create or list workspaces even though its IAM policy allows every action, yet still manage to attach an already-registered encryption key to its own workspace with `UpdateWorkspace`. Given a telemetry destination's ID, it can also join its workspace to that destination or take it off. The explanation is scope: account-scoped actions, including `CreateWorkspace`, `ListWorkspaces`, the encryption key actions and the account-scoped telemetry destination actions, are silently filtered out when `aws-external-anthropic:*` is allowed on a single workspace ARN.